**Forum reply: "High effort scored below low effort on the same Claude model. Is my eval broken?"**

Probably not, and your cost search can continue. In a Claude model × effort grid (model tiers as rows, effort notches from low to high as columns), quality along the effort axis is only weakly monotone. One measured model family showed what you describe: on single-run screens the high notch came in under the low notch. The difference was inside the measured noise band of about ±6, so it counts as a tie, and the high notch used 1.7× the tokens to get it. Compare your gap with your own eval's noise before reading anything into it.

The staircase walk, which starts at the top-left cell and steps monotonically instead of running every cell, never leans on effort improving quality. It rests on two other patterns:

- **Cost climbs with effort inside one tier.** Every row of both measured programs showed this. It does not extend across rows, because the cost bands of different tiers can overlap.
- **At equal effort, the higher tier scores better.** Every measured pair agreed. State this one in your plan as the load-bearing assumption: if it bends on your workload, the walk discards the wrong cells, and the confirmation check you registered beforehand exists partly to expose that.

You may be tempted to conclude that a strong tier at low effort is now your answer. That pattern was measured at list prices on ordinary-sized tasks, and it depends on the benchmark. Finish the walk so that your eval verifies it.